# Code review: turning a nit into a lasting Claude Code rule

A pull request (PR) written with Claude Code introduces a TypeScript enum in a codebase whose maintainers prefer literal unions. The repository already has the GitHub Action set up, which a teammate installed by running `/install-github-app` in Claude Code. With it in place, reviewers can tag `@claude` in PR comments.

**Reviewer's first draft**

```
nit: use a string literal, not ts enum
```

This comment fixes one line in one PR, and it records nothing for later sessions.

**Reviewer's final comment**

```
nit: use a string literal, not ts enum  @claude add to CLAUDE.md to never use enums, always prefer literal unions
```

Tagging `@claude` adds the learning to `CLAUDE.md` as part of the review. `CLAUDE.md` is the instruction file that the Claude Code team advises keeping as a single shared copy at the repo root, checked into git, with the whole team contributing. Each time Claude gets something wrong, the lesson goes into that file. The practice is called "Compounding Engineering," since every correction improves every future session.

**Notes the reviewer leaves for the author**

- When you correct Claude Code during a session, close with "Update your CLAUDE.md so you don't make that mistake again." Claude writes rules for itself well.
- Avoid shipping the first solution unchallenged. "Prove to me this works" has Claude diff behavior between `main` and your feature branch.
- Before opening the next PR, try "Grill me on these changes and don't make a PR until I pass your test," which makes Claude validate your understanding of the change first.